`betas` is an optional list of strings on `anthropic_beta_telemetry_destination`, the Anthropic Terraform provider's resource for an OpenTelemetry destination. Its values are sent in the `anthropic-beta` header, in addition to the provider's own `betas`. Changing only this list updates the resource in place. If the API stops accepting one of the values, correct the list and run:

```
terraform apply -refresh=false
```